# How to deploy the Pitch Agent managed-agent template

The Pitch Agent template lives in Anthropic's GitHub repository anthropics/financial-services, in the directory `managed-agent-cookbooks/pitch-agent`. It carries comps (comparable companies), precedents and an LBO (leveraged buyout) analysis through to a branded pitch deck, end to end. The directory is the Managed Agent cookbook for `POST /v1/agents`, and it shares its source with the `pitch-agent` Cowork plugin.

**Step 1: set three environment variables.** The deployment needs `ANTHROPIC_API_KEY`, plus `CAPIQ_MCP_URL` and `DALOOPA_MCP_URL` for the two data connectors, CapIQ and Daloopa.

**Step 2: run the deploy script from the template's directory.** The relative path climbs two levels to the repository's `scripts` folder, and the argument is the agent's slug.

```bash
export ANTHROPIC_API_KEY=sk-ant-...
export CAPIQ_MCP_URL=... DALOOPA_MCP_URL=...
../../scripts/deploy-managed-agent.sh pitch-agent
```

The script uploads skills, creates the leaf workers and calls `POST /v1/agents` with the resolved config. Leaf workers are the agents among which the template divides its work. This template has three of them: `researcher`, `modeler` and `deck-writer`. Exactly one, `deck-writer`, holds the `Write` tool.

**Step 3: consult the steering events.** A steering event is the message that tells the agent what to do. The template's steering events are given in `steering-examples.json`.

**Step 4: collect the output.** Two artifacts land in the `./out` folder. The pitch deck is written to `./out/pitch-<target>.pptx`, and the model is written to `./out/model.xlsx`. They are produced via `pptx-author` and `xlsx-author`.